Marisol manages the engineering budget at a logistics firm whose teams build on Claude. Halfway through a spending period, she wants to see how much each person in the organization is allowed to spend and how much each has already used.

The Claude API has an organization endpoint for this question, called List Effective Spend Limits. It is a GET request to this path:

```
GET /v1/organizations/spend_limits/effective
```

The endpoint lists two things for each member of the organization. One is the member's effective spend limit, and the other is the member's period-to-date spend, meaning the amount spent so far in the current period. Because both figures are listed per member, Marisol can compare each person's spending with that person's limit. She asks a developer on her team to send the GET request to `/v1/organizations/spend_limits/effective` and share the list with her.